**Q: Which controls does a diff review playground give the reviewer?**

The diff review template of the playground skill, in the playground plugin of anthropics/claude-plugins-official, defines four controls for the HTML page it describes:

- **Line commenting:** clicking any diff line opens a textarea below that line.
- **Comment indicator:** a badge on commented lines shows which lines have feedback.
- **Save/Cancel:** buttons in the comment box persist or discard the comment.
- **Copy prompt:** a button in the prompt panel copies all comments to the clipboard.

In order of use, a reviewer clicks a line, types in the textarea, saves or cancels, sees the badge on each commented line, and copies all comments from the prompt panel.